His company just announced access to an AI coding agent, but a data analyst who maintains a few internal scripts rarely uses the command line and would rather not paste an install command he doesn't understand. He asks whether there is an ordinary app he can use.

There is: Claude Code is built into Claude Desktop, so starting there takes about two minutes and three steps.

1. Download Claude Desktop.
2. Sign in with the company account.
3. Open the Code tab.

Claude Code in the Code tab is the same agent offered through the terminal CLI, the VS Code extension and the JetBrains plugin. It reads the real codebase, edits files, runs commands and asks permission before anything risky. A good first request is "Walk me through how [module] handles [X]," filled in with one of his own scripts.